An agent must never see a partly written credentials file while a refreshed Linked billing access token (Claude Platform OAuth, beta) is being saved in its sandbox. The way to ensure that is to fill a separate file with mode `0600` and then rename it over the existing one. In Python, `tempfile.mkstemp` supplies the new file, `json.dump` fills it, and `os.replace` swaps it in. Below, `config_dir` is a `Path`, `profile` names the file, and `body` is the credentials dictionary.

```python
credentials_dir = config_dir / "credentials"
credentials_dir.mkdir(mode=0o700, parents=True, exist_ok=True)
handle, temporary_path = tempfile.mkstemp(dir=credentials_dir)  # mode 0600
with os.fdopen(handle, "w") as temporary_file:
    json.dump(body, temporary_file)
os.replace(temporary_path, credentials_dir / f"{profile}.json")
```